Old transcripts and other session files under `~/.claude/` normally disappear once they pass the age set by `cleanupPeriodDays`, because Claude Code sweeps them away. One kind of session never performs that age-based cleanup: a run of `claude -p` that also passes `--bare`. Claude Code calls this bare mode. If you expected a particular run to clear expired files and it didn't, check whether the command combined `-p` with the `--bare` flag.